The Flutter Video SDK event handling example in the partner-built Zoom plugin (anthropics/knowledge-work-plugins) names five groups of typical events to prioritize. They are session join and leave; user join, leave, video and audio status; share status; error and subscribe-fail events; and chat or command channel events. The example calls these the typical events to prioritize when an app handles Zoom Video SDK events.